A recruiting platform has Claude screen cover letters submitted through a public form, with the hiring manager's private salary notes in the same conversation. A product manager suggests also letting Claude open applicants' portfolio links.

The web fetch tool on Claude Platform retrieves webpages and PDFs, so it could read those portfolios, but this setup is the risky kind. Enabling web fetch where Claude processes untrusted input alongside sensitive data poses data exfiltration risks, meaning that data could be carried out of the conversation. The tool should be used only in trusted environments or when handling non-sensitive data. Here the cover letters come from anyone, and the salary notes are sensitive.

Built-in restrictions help: Claude can fetch only URLs that previously appeared in the conversation, never ones found only in its own output. Residual risk remains even so. The team can leave web fetch disabled, or use it in conversations containing only non-sensitive data.